**Porting a TypeScript service on Cloud Run to PHP. Does the Anthropic SDK option `identityTokenProvider` keep its name?**

It doesn't; the PHP SDK calls it `identityProvider`. This is the option that lets the Anthropic SDK run the Workload Identity Federation token exchange and refresh loop for you, and each language names it differently:

| Language | Option |
|---|---|
| Python | `identity_token_provider` |
| TypeScript | `identityTokenProvider` |
| PHP | `identityProvider` |
| C# | `IdentityTokenProvider` |
| Go | `option.WithFederationTokenProvider()` |
| Java | `IdentityTokenConfig` |
| Rust | `.identity_token()` |

Where the option takes a token provider, pass one that returns a fresh Google identity token from the metadata server, so the SDK can call it again when it repeats the exchange.